**Q: Scopes for commenting on Zoom tasks?**

A: There are three, one for each comment endpoint in Zoom Tasks. The granular OAuth scopes reference in the partner-built Zoom plugin for Claude, kept in the anthropics/knowledge-work-plugins repository, assigns `tasks:write:comment` to adding a comment to a task, `tasks:delete:comment` to deleting a task's comment, and `tasks:read:comments` to getting a task's comments. The read scope is plural, while the write and delete scopes are singular. All three are also available with an `:admin` suffix, as `tasks:write:comment:admin`, `tasks:delete:comment:admin` and `tasks:read:comments:admin`.